A calendar event, picked up by the deploying firm's own workflow engine, is the typical trigger for the client-meeting briefing agent in Anthropic's anthropics/financial-services repository. Teams that want to see example steering events can open `steering-examples.json`, which ships in the template's directory. The template that works this way is the Meeting Prep Agent (`meeting-prep-agent`), deployed as a Claude Managed Agent.